A construction-estimating tool signs its own HTTP requests to Claude. While moving from Amazon Bedrock to Claude Platform on AWS, the developer updates the URL and leaves the signing code and IAM policy naming `bedrock`. A nightly script at the same company authenticates with a Bedrock API key.

Both need changes. With SigV4, the AWS request-signing method, the service name for Claude Platform on AWS is `aws-external-anthropic`. That string is also the IAM action namespace, and policies need two STS actions in addition. It replaces `bedrock` for code coming from `bedrock-runtime`, and `bedrock-mantle` for code coming from the `bedrock-mantle` integration.

The estimator therefore signs for `aws-external-anthropic` and gets a policy written in that namespace. The nightly script swaps its Amazon Bedrock API key for a new Claude Platform on AWS API key, and the IAM permissions to use that key must be granted too.